A developer who never opens chat on a given day can still appear in that day's Claude Enterprise numbers. One Claude Code session is sufficient, whether it ran locally or remotely, provided that it is associated with the organization and involved tool use or git activity. A colleague qualifies through a single Cowork session with tool use or message activity, and another by sending one chat message in Claude. Each of these people is an active user for the day in the Claude Enterprise Analytics API.